`open_telemetry=False`, passed to the `Anthropic(...)` constructor in the Anthropic Python SDK, turns OpenTelemetry spans off for the client being created. The setting applies to that one client. The same argument otherwise takes a dict of tracing settings, so `False` is the alternative form to use when the client should emit no spans.

```python
from anthropic import Anthropic

quiet_client = Anthropic(open_telemetry=False)
```